**Is there a "cache hit" boolean on the response?**

*Writing an integration test for prompt caching with Claude in C#. I went looking for something like a hit flag to assert on and came up empty. What should the test read?*

Read the token counters in `Usage`. The Claude C# SDK reports caching activity through two fields on the response: `CacheCreationInputTokens` and `CacheReadInputTokens`. The first counts input tokens written to the cache, and the second counts input tokens read from it, which is the evidence of a hit.

```csharp
Console.WriteLine($"created: {response.Usage.CacheCreationInputTokens}");
Console.WriteLine($"read: {response.Usage.CacheReadInputTokens}");
```

Have the test send a request whose system prompt block carries `CacheControl = new CacheControlEphemeral()`, repeat it, and inspect both fields on each `response` returned by `client.Messages.Create`. The read figure on the repeated call is the one to assert on.